**Q: I'm new to Twilio. Why would one of its own product directors say that building production apps on it is hard?**

Michael Carpenter, Director of Product on Twilio's Programmable Voice team, told Anthropic that no single thing is difficult. The trouble, in his view, is that the surface area is enormous, with dozens of products and thousands of parameters, and that failures are often silent. He gave three examples:

- A misconfigured webhook doesn't throw an error. It just doesn't fire.
- A call that fails to connect can show completed status, because the parent call completed even though the child call never answered.
- A recording callback with a relative URL generates an error that Twilio logs in the debugger, "where no one looks."

This was the developer problem behind his Feature Factory, a development system built with Claude Code.